**An integration test that hangs after the last session**

The build pipeline for a school-timetabling product queues three test sessions, starts a TypeScript worker, and then stalls. All three sessions get handled, but the worker keeps waiting for a fourth until the pipeline's timeout kills it.

The worker uses the work poller, the SDK helper that polls a self-hosted environment's queue in Claude Managed Agents (beta) and hands over each claimed session. It is `new WorkPoller()` in TypeScript, `work.poller()` in Python and `environments.NewWorkPoller()` in Go. Its `drain` option (Go: `Drain`) decides what happens when the queue is empty: stop polling, or wait for new work.

Turning `drain` on makes the poller quit once no items remain, so the test step finishes by itself. Shortening `blockMs` would not fix the hang, because that option only sets how long each poll waits before the helper polls again.